# Migration checklist: deleting a manual `while` loop in favor of the Claude tool runner (Python)

Use this list when a working agent built on `client.messages.create` is ready to move to the tool runner, a beta-namespace feature of the Anthropic Python SDK. The running case is a calendar agent on `claude-opus-5-6` with two tools, `create_calendar_event` and `list_calendar_events`.

- [ ] **Turn each tool into a decorated function.** Import the decorator with `from anthropic import beta_tool` and put `@beta_tool` above the function.
- [ ] **Remove the hand-written `input_schema` objects.** The decorator builds the schema from the function's signature.
- [ ] **Delete the loop.** Calling the API, testing `stop_reason`, executing tools, appending results and going around again are now the runner's work.
- [ ] **Delete the plumbing around it.** The runner wraps errors, formats results and manages the conversation internally.
- [ ] **Add the single call** shown below, passing the functions themselves in `tools`.

```python
final_message = client.beta.messages.tool_runner(
    model="claude-opus-5-6",
    max_tokens=1024,
    tools=[create_calendar_event, list_calendar_events],
    messages=[
        {
            "role": "user",
            "content": "Check what I have on Monday, March 30, 2026, then schedule a one-hour planning session that day that avoids any conflicts.",
        }
    ],
).until_done()

for block in final_message.content:
    if block.type == "text":
        print(block.text)
```

- [ ] **Keep `.until_done()`.** It runs the loop until completion and gives back the final message, whose text blocks hold the answer.
- [ ] **Compare results.** For this prompt, the expected output matches the manual version: Claude finds the 2pm to 3pm meeting and books the planning session for 10am to 11am. The program should be roughly half as long, with each schema living next to its implementation.